The owner of a fitness studio is making a promotional video from member interviews. He has little supporting footage of his own and is curious what else a Claude video plugin offers beyond cutting and exporting. Eddie AI's listing in the Claude marketplace includes four further tools by name: `detect_beats`, `find_stock_broll`, `build_document` and `create_recipe`. The name closest to his shortage of supporting shots is `find_stock_broll`, since B-roll is the term for such footage. The listing presents these four as names in its tool list, next to others such as `add_brolls` and `add_music_track`. His route to an edit is the standard one: upload the footage to Eddie, give Claude the project link and ask for what he needs.